**How rule R6 holds by construction**

Rule R6 of Anthropic's k12-lesson-differentiation skill requires the same context and the same core tasks across tiers. The skill meets it by construction, no matter how the documents get produced, by settling the contents of the whole set in one place. Tasks, scaffolds, answer spaces, vocabulary items and teacher notes are all fixed there, along with the precise wording of any text used in several documents, which leaves the teacher plan and the tiers no room to disagree. That one place is the file `differentiation.json`.